**I already fixed the Marketplace endpoint URL for my Zoom Rivet webhooks. If events still don't arrive, I should also look at the secret token and my ngrok tunnel, right?**

Right. For webhooks that never reach handlers, the Rivet troubleshooting guide in the partner-built Zoom plugin of Anthropic's knowledge-work-plugins repository lists both alongside its URL checks. Confirm that `webhooksSecretToken` matches the app configuration. Then confirm two things about ngrok: the forward must be active, and it must be mapped to the receiver port. A running tunnel aimed at some other port does not pass that check. The symptom for this group of checks is `client.start()` succeeding while no event callbacks fire.